**Our plate reader exports Excel files and another instrument only gives PDFs. Can Anthropic's Bio-Research plugin convert these to Allotrope format?**

That is the job of the Instrument Data to Allotrope skill in the Bio-Research plugin. It takes laboratory instrument output files in PDF, CSV, Excel or TXT form and converts them to Allotrope Simple Model (ASM) format, so both of your file types are accepted. The skill supports 40+ instrument types. Plate readers are among them, along with cell counters, spectrophotometers, qPCR and chromatography systems.